**Q: Zoom Smart Embed command messages: which ones are core?**

Five, going by the Smart Embed Event Contract, a reference file in the phone skill of the partner-built Zoom plugin for Claude. Under its heading for core initialization and command messages, the contract lists:

- `zp-init-config`
- `zp-make-call`
- `zp-input-sms`
- `zp-contact-search-response`
- `zp-contact-match-response`

All five share the `zp-` prefix. The contract keeps them in a separate list from the emitted event types, whose names all end in `-event`, as in `zp-call-connected-event`. The last two messages end in `-response`, but the contract still groups them with the initialization and command messages rather than with the events.